`allowedProviders` is a list in Claude Code's managed settings. Where it is set, it must include `"anthropic"` when Claude Desktop migrates from a cloud provider to Claude Enterprise. Tasks need that value to start in Claude Enterprise. Code sessions and Claude Code in a terminal need it too when they don't use the Claude apps gateway. Once `"anthropic"` is added, or once `forceLoginMethod` and `forceLoginGatewayUrl` are removed, terminal Claude Code also accepts sign-ins from Anthropic accounts outside the organization, unless the administrator restricts login to the organization.